Before approving a tight bid, a plant controller wants to see how far the hours could swing and whether other evidence disagrees. Four columns on the quote-build skill's internal sheet, in the Claude for Manufacturing plugin, show this per operation.

Setup h (setup hours) and Run min/pc (run minutes per piece) each appear as low / expected / high, with each bound's source. The skill never takes a range from a percentage band that nobody measured.

An operation's basis is the highest rung of the hours ladder that exists for it, such as a current routing. The Other rungs column lists every other rung with its setup, its run and its variance against that basis. The Variance drivers column names what differs between the numbers, and assumed plant values are tagged, so that a guessed tool-change time is visible as a cause of the gap.